An online bike shop gave its support agent a way to issue store credit through the shop's own Ruby code. The handler runs as soon as the agent requests it, with no check on whether that request was permitted.

Claude Managed Agents puts a verdict on the request itself. A custom tool call arrives as an `agent.custom_tool_use` event, and its `evaluated_permission` field has to be read before any code runs. An `ask` must be confirmed before the tool runs, so the credit waits for that confirmation. A `deny` must never be run, and it must never be answered either: the handler issues no credit and sends no `user.custom_tool_result`.

For a call that may go ahead, the handler runs the tool and returns its output with the Ruby SDK's `client.beta.sessions.events.send_`, putting the event's id in `custom_tool_use_id`.